**SDK retries and user profile creation**

The SDK's retry of timed-out requests can turn one user profile create call into two profiles for the same end customer on Claude Platform. Store the ID from the response, and send only that one. In Python:

```python
client = anthropic.Anthropic()

profile = client.user_profiles.create(
    access_type="passthrough",
    external_user_details={"reference_id": "cust-8f2a1c", "country": "US"},
)

print(profile.id)
```

`profile.id` is the value for your customer record. The extra profile does no harm, and you may delete it.